**Q: Does the cowork-plugin-customizer skill only search for Gmail when a plugin needs an email connector? And what about calendar, design and analytics tools?**

Gmail is only one of the email keywords. In the category-to-keyword mapping that the cowork-plugin-customizer skill (in Anthropic's anthropics/knowledge-work-plugins repository) gives for `search_mcp_registry`, the tool that searches the MCP directory, the `email` category maps to `["gmail", "outlook", "email"]`.

The other three you asked about are mapped as follows. The `calendar` category uses `["google calendar", "calendar"]`. The `design-graphics` category uses `["figma", "sketch", "design"]`. The `analytics-bi` category uses `["datadog", "grafana", "analytics"]`.